**Q: My memory handler returns an empty result after removing a file, and stays quiet when the file wasn't there to begin with. Should Claude get more than that?**

Yes, give it text for both outcomes, because Claude reads whatever your tool result contains. For the `delete` command of the Claude API memory tool, the recommended strings are these:

* Removed: `"Successfully deleted {path}"`
* No such file or directory: `"Error: The path {path} does not exist"`

Deleting `/memories/old_file.txt` therefore returns `Successfully deleted /memories/old_file.txt`. Repeating the call afterward returns `Error: The path /memories/old_file.txt does not exist`, with `is_error` set to `true` on the tool result. Both strings apply equally to files and directories. You can use different wording if your application needs it.